**The attribution block and cache breakpoints in `$.model.complete`**

The attribution block is short text that Claude Code places at the start of the system prompt in a mod's `$.model.complete` request, and its fingerprint comes from the start of the user message. The `api.anthropic.com` endpoint strips the block before caching. Other endpoints receive it as part of the prompt, so a cache breakpoint in `system` can miss when `prompt` starts differently. Through Amazon Bedrock, Claude Platform on AWS, Google Cloud's Agent Platform, Microsoft Foundry, or an LLM gateway, set the breakpoint in `prompt`.